**Missing debug output from a local MCP server**

A developer adds a debug line to a Python tool on a local MCP server, runs it with Claude Code, and usually finds nothing in the terminal:

```python
print("Searching rooms")
```

The cause is how a stdio (standard input and output) server communicates. It answers the app that started it through standard output, so that stream is delivered to Claude Code or a similar app, and nothing except MCP messages may travel on it. Standard output is also the destination of Python's `print()`.